Session recovery, or auto-reconnect, in the Zoom Cobrowse SDK handles a customer refreshing the page. The zoom-cobrowse-sdk skill in the partner-built Zoom plugin (anthropics/knowledge-work-plugins) calls `session.getSessionInfo()` inside the `init` callback. If `sessionStatus` is `'session_recoverable'`, `session.join()` rejoins the previous session; otherwise `session.start({ sdkToken })` begins a new one. The recovery window is 2 minutes, after which the session ends.

```javascript
ZoomCobrowseSDK.init(settings, function({ success, session, error }) {
  if (success) {
    const sessionInfo = session.getSessionInfo();
    if (sessionInfo.sessionStatus === 'session_recoverable') {
      session.join();  // Auto-rejoin previous session
    } else {
      session.start({ sdkToken });
    }
  }
});
```